The Messages API is the only Claude API whose OpenTelemetry status is Available on all seven platforms that list tracing. Those are the Claude API, Claude Platform on AWS, Claude Models on Google Cloud (Anthropic managed), Amazon Bedrock, Amazon Bedrock (bedrock-runtime), Claude Models on Google Cloud (Google managed), and Microsoft Foundry. Every one of them covers all models. OpenTelemetry is a vendor-neutral standard for recording requests as traces; Managed Agents, the other API it can trace, appears on three of the seven.